A tabletop role-playing companion app lets Claude roll dice and look up spells through the developer's Python functions. He has the outcomes in hand but is unsure what to add to the conversation history before calling the Claude API again. His first draft appended only the results.

A hand-written agentic loop adds two messages per pass, in order. First comes Claude's own response as an `assistant` message, including its `tool_use` blocks (the requests to run tools). Next comes a `user` message holding the `tool_result` blocks.

```python
messages.append({"role": "assistant", "content": response.content})
messages.append({"role": "user", "content": tool_results})

response = client.messages.create(
    model="claude-opus-5-6",
    max_tokens=1024,
    tools=tools,
    messages=messages,
)
```

The `tool_results` list holds one result for every `tool_use` block in the response. If one response requests both a dice roll and a spell lookup, both results travel together in that single `user` message.